**Worked example: from four agreements to a flagged practice profile**

This hypothetical case follows the cold-start-interview skill of the commercial-legal plugin in Anthropic's claude-for-legal GitHub repository. A small contracts team has no CLM (contract lifecycle management system) and keeps agreements in scattered Drive folders.

**The request.** The skill has Claude ask first for standard templates, which show the position before negotiation, and then for 5-10 recent signed agreements, noting that 20 gives a clearer pattern. The team finds its templates and four signed agreements. That is acceptable: users with fewer than five share what they can, and for teams with poor visibility the skill treats templates plus even 3-5 agreements as better than nothing.

**The ingestion.** Four steps follow.

1. Read the templates and extract starting positions. Suppose the template caps liability at 12 months of fees.
2. Read the signed agreements for actual terms. Suppose two of the four carry a higher cap.
3. Compute the delta between signed terms and the templates or stated positions. In the skill's words, "The delta is the real playbook."
4. Look for patterns by agreement type and counterparty size. If both higher caps were signed with enterprise counterparties, that fits the skill's observation that teams often have different effective fallbacks for enterprise versus startup counterparties, or for vendor versus customer paper.

**The write-up.** Before writing the practice profile, Claude is told to re-read the documents shared in Parts 2, 3 and 4 instead of relying on memory from earlier in the conversation, and to use the team's own words where it can. Because visibility was poor, every section gets the flag below, where N would be 4 in this case.

```
[LIMITED DATA — N agreements reviewed]
```